**Keeping the runner's environment key out of shell history**

To hand Claude Code self-hosted runners their environment secret on Kubernetes without leaving it in your shell history, pass it through a temporary file. The value is the one you copied at **Copy environment key** in the admin UI. The first command below makes the namespace. The second waits for input: paste the key, hit Enter, and finish with Ctrl-D. The third loads the file into the Secret named `claude-runner-environment-secret`.

```bash
kubectl create namespace claude-runners
(umask 077 && cat > ./environment-secret)
kubectl create secret generic claude-runner-environment-secret -n claude-runners --from-file=environment-secret=./environment-secret
```

Remove `./environment-secret` once the Secret exists. Self-hosted environments are a public beta for Team and Enterprise plans.